Anthropic's 2026 Agentic Coding Trends Report compares single coding agents with multi-agent teams. A single-agent workflow processes tasks sequentially through one context window, and the report associates it with sequential bottlenecks, a single perspective with blind spots, scope limited by the context window, general-purpose reasoning and minutes-to-hours tasks. Multi-agent teams are credited with parallel processing, diverse views that catch issues, distributed context capacity, role-specific specialties and days-to-weeks projects.